A conference moderator is preparing a panel on who does what when an AI lab, a wealth business and an individual advisor all have a part in the same work. She wants a short image to open with and needs to credit it properly.

Dynasty offered one in a quote in Anthropic's announcement of Claude for Financial Advisors, the suite of connectors and workflow skills announced on September 14, 2026: "Anthropic is the engine, Dynasty is the plane, and the advisor is always the pilot."

The quote goes on to explain the metaphor. Dynasty said it builds the plane so that advisors can fly it at scale and safely, without ever touching the machinery underneath. The result, according to Dynasty, is that advisors get their time back rather than another dashboard. The moderator should attribute the wording to Dynasty, since it is the way Dynasty says it sees the relationship.